**How do I make a number in my Claude Code mod survive quitting and relaunching? I figured I'd have to write my own file.**

Mods have `$.store` for this, a key-value store that persists between sessions on your machine. Write the value whenever it changes, for instance in a button's `onPress` callback:

```javascript
await $.store.set('count', count)
```

Read it back when the next session begins. The `session.start` hook, which runs before your first prompt, is a good place:

```javascript
on('session.start', async ($, e, next) => {
  const saved = await $.store.get('count')
  if (typeof saved === 'number') count = saved
  return next(e)
})
```

The type check keeps the starting value of `count` when no number has been saved yet. To clear the value, call `$.store.delete('count')`.